# Negative Values and Log Scales: matplotlib Compared with Recharts

The graphing skill in the claude-tag-data-viz plugin produces charts along two paths. PNG and SVG files are drawn with matplotlib, and self-contained interactive HTML pages are built with Recharts components. Its list of gotchas covers two kinds of data that need attention on the y axis: negative values and log scales.

| Situation | matplotlib (PNG, SVG) | Recharts (interactive HTML) |
|---|---|---|
| Negative data | Handled, but check that the y limits include the negative values | The y domain defaults to starting at zero, so pass an explicit `domain` on the YAxis |
| Log-scaled data | No matplotlib-specific warning | Pass an explicit `domain` on the YAxis |

For negative values, matplotlib's handling still needs a look at the y limits. The skill also asks for a zero line whenever bars go both ways, above and below zero.

Recharts needs an explicit setting. The skill's template component creates the axis with no properties at all:

```js
e(R.YAxis, null)
```

Because Recharts y domains start at zero by default, that line has to gain a `domain` when the data is negative or log scaled.

Log scales bring a separate trap for bar charts. A bar whose value equals the axis minimum is drawn with zero height. The skill's helper kit, chartkit, provides `log_floor(values)` for this case. It gives a lower bound one decade down, which places the axis minimum beneath the smallest bar. Like chartkit's other small data helpers, it is meant to be used only when it fits the data.